The AI-assisted generation prompt in the plugin-dev agent-development skill turns a description into a configuration for a Claude Code plugin agent. It states five requirements:

```
Requirements:
1. Extract core intent and responsibilities
2. Design expert persona for the domain
3. Create comprehensive system prompt with:
   - Clear behavioral boundaries
   - Specific methodologies
   - Edge case handling
   - Output format
   - A "When to invoke" section listing 2-4 trigger scenarios as prose bullets
4. Create identifier (lowercase, hyphens, 3-50 chars)
5. Write description with triggering conditions and a short prose summary of trigger scenarios
```

The identifier is the agent's name, and the description defines when Claude should trigger the agent.